**Our approval prompt is wired only into the live loop. For reconnects to Claude Managed Agents, history just feeds the dedupe set. Any gap?**

One gap. History can hold a paused tool call, meaning its evaluated permission is `ask`, that has no confirmation and no result. That call still needs your decision, and because its id is in the dedupe set, the live loop would skip it. Answer paused calls from both places, using the same Java confirmation event as in normal streaming:

```java
client.beta().sessions().events().send(session.id(), EventSendParams.builder()
    .addEvent(BetaManagedAgentsUserToolConfirmationEventParams.builder()
        .toolUseId(toolUseId)
        .result(BetaManagedAgentsUserToolConfirmationEventParams.Result.ALLOW)
        .build())
    .build());
```

`toolUseId` is the paused call's id. Use `Result.DENY` to refuse. The decision comes from a person or from your own rule, and an unattended client should deny.